**"Host unreachable" in Claude Desktop SSH. Meaning?**

Your computer couldn't open an SSH connection to the remote machine. Claude Desktop reports that situation with any of these messages:

* `Host did not respond`
* `Host unreachable`
* `Host name not found`
* `Connection refused`
* `Connection timed out`
* `Network error`
* `SSH handshake failed`
* `Host closed the connection`

The next step depends on your setup. If the machine takes more than 30 seconds to respond, or you reach it through a jump host (a machine between your computer and the remote one) or a `ProxyCommand`, treat it as a timeout or jump host failure. In all other cases, or if the message persists after that, try the connection with `ssh` in a terminal.